**Reporting a new URL or title after a page load**

Once a tab lands on a different address, or its title changes, the tool result carries a `browser_state` block, the block type used to report tab titles and URLs, next to a brief line of text confirming the action. The short text is the baseline for every successful call; the extra block is tied to a change in URL or title. This convention applies to `navigate`, a member of Claude's browser use tool, `browser_toolset_20260801`, and your application's executor builds the result.